**Worked example: opening a Zoom Contact Center chat on iOS**

An iOS developer wants a screen in the app to open a Zoom Contact Center chat. The partner-built Zoom plugin in Anthropic's knowledge-work-plugins repository gives this Swift pattern for the job:

```swift
let item = ZoomCCItem()
item.sdkType = .chat
item.entryId = chatEntryId

let chat = ZoomCCInterface.sharedInstance().chatService()
chat.chatDelegate = self
if chat.status == .initial {
    chat.initialize(with: item)
    chat.login()
}
chat.fetchUI { vc in
    if let vc { self.navigationController?.pushViewController(vc, animated: true) }
}
```

After the `ZoomCCItem` describing the channel is built, the code asks the `ZoomCCInterface.sharedInstance()` singleton for the chat service through `chatService()` and assigns `chatDelegate`. The video and scheduled callback channels work the same way under different names: `videoService()` with `videoDelegate`, and `scheduledCallbackService()` with `scheduledCallbackDelegate`.

With the delegate already assigned, the code checks the service's status. `initialize(with: item)` runs only when `status == .initial`; with any other status the block is skipped. Inside that same check, directly after initialization, comes `chat.login()`. Chat is the only one of the plugin's three channel patterns that makes this call, so a developer adapting the snippet to match the plugin's video or scheduled callback pattern drops that line.

The last step lies outside the status check. `fetchUI` takes a closure and passes it an optional view controller, `vc`. The pattern unwraps it with `if let vc` and, when a value is present, pushes it using `navigationController?.pushViewController(vc, animated: true)`.